**Q: Should I hold back parts of the spec and reveal them as Claude Opus 5 progresses? I'm building a checkout feature and I'm used to finding TODO placeholders at the end.**

Hand over everything at the start. In agentic coding, Claude Opus 5 performs best when it is given the complete task specification up front and then left to run. For your checkout feature, that means writing out the full requirements in the opening request instead of releasing them in stages. The placeholder habit you remember is less of a concern here, because Claude Opus 5 completes full tasks rather than leaving stubs or placeholders. End-to-end feature work and multifile features are among the coding tasks where it is strongest.